**Getting an allow or deny decision before Claude processes content**

Suppose a Claude Enterprise organization wants its own security service to approve or reject prompts and tool calls before Claude sees them. The feature built for this is Inference hooks. Content selected for checking waits while the organization's chosen AI security server decides between allow and deny. Prompts and tool calls are covered by default. An organization that also wants uploaded files examined, along with their Microsoft Purview sensitivity labels (MIP labels), can do so through the same feature, though that part is in beta.